A market research product has a director agent and a manager agent that already coordinates its own workers. The developer tries to put the manager under the director, and separately wonders whether the director can hand tasks to copies of itself.

The first plan doesn't work in Claude Managed Agents (beta). An agent that has `multiagent` set can't be listed as another agent's subagent (an agent that receives delegated tasks), nor in another agent's `workflows.predefined_agents`, the list available to background workflow runs. The second plan does work: an agent can list itself in either list with `{"type": "self"}`. In JSON:

```json
{
  "multiagent": {
    "type": "multiagent_20261001",
    "subagents": {
      "type": "enabled",
      "predefined_agents": [{ "type": "self" }]
    }
  }
}
```

That entry reads back as the agent's own `id` and `version`. The `multiagent_20261001` type is unavailable on Amazon Bedrock.